**I've been putting off replacing our Claude Platform MCP tunnel token because I assumed it would kill every live connection the moment I clicked. Is that what happens?**

No. **Rotate token**, on the tunnel's detail page in the Claude Console, invalidates the current tunnel token and issues a new one, but cloudflared connections from your tunnel stack that are already established are not severed.

That gives you a simple sequence: rotate the token, redeploy the tunnel stack in your network with the new value, and let the old connections drain. Rotating requires the admin role in your organization; the developer role can view tunnels but not change them. The rotation is recorded in the Compliance API activity log. MCP tunnels are a research preview feature.